**How do I write my own browser driver for Claude's browser use tool? And what happens to actions I skip?**

In Anthropic's Python and TypeScript SDKs, where the browser toolset class is in beta, a driver is the code that operates the browser. Write it as a subclass of `BetaAbstractBrowserToolset20260801` and override the members (individual actions such as `navigate` or `screenshot`) that your browser supports.

You don't have to cover them all. Any member you leave unimplemented goes to the API marked as disabled. Should Claude call it regardless, the SDK answers with an error and the run carries on.

One thing alters this: overriding the `execute` method changes which members are sent as disabled, because the SDK then counts every member as implemented.